A QA tester checking a virtual fitness class app opens the browser console and finds it filling with red lines. The instructor's video plays and the sound is fine, but the same cross-origin error keeps repeating, and he wonders whether the class is about to break.

The lines are CORS (cross-origin) 531 errors to `log-external-gateway.zoom.us`. The app uses the Zoom Video SDK for web, and the troubleshooting guide in the partner-built Zoom plugin describes this symptom as console spam. Its stated impact is "Usually telemetry-only; does not block core session/media." The same guide attributes CORS errors to that host to COOP/COEP headers blocking telemetry. Those are the `Cross-Origin-Opener-Policy` and `Cross-Origin-Embedder-Policy` server headers that it lists for SharedArrayBuffer. The word "usually" matters, so the tester should still confirm that no join or media API calls are failing.